`members.remove` and `members.add`, both under `client.beta.organization.rbac_groups` in the Python SDK, manage Claude Enterprise group membership through the Admin API but arrange their arguments in opposite ways. `remove` accepts the user ID as its positional argument and the group as the keyword `rbac_group_id`. `add` accepts the group ID positionally and the person as the keyword `user_id`.

```python
import anthropic

client = anthropic.Anthropic()

client.beta.organization.rbac_groups.members.add(
    "rbac_group_01UvWxYzAbCdEfGhIjKlMn", user_id="user_01AbCdEfGhIjKlMnOpQrSt"
)
client.beta.organization.rbac_groups.members.remove(
    "user_01AbCdEfGhIjKlMnOpQrSt", rbac_group_id="rbac_group_01UvWxYzAbCdEfGhIjKlMn"
)
```